Jamal maintains an add-on for his sales team and tracks its revisions in a text file with dates beside each one. He would like the history to live with the add-on itself and to publish the next revision from Python.

The Anthropic Python SDK handles organization plugin versions under `client.organization.plugins.versions`.

```python
# client: an Anthropic Python SDK client
versions = client.organization.plugins.versions
new = versions.create(plugin_id, **params)
history = versions.list(plugin_id)
one = versions.retrieve(version, plugin_id=plugin_id)
```

`create` POSTs to /v1/organizations/plugins/{plugin_id}/versions and returns a `PluginVersion`. `list` sends a GET to that path and returns `SyncPageCursor[PluginVersion]`. `retrieve` calls GET /v1/organizations/plugins/{plugin_id}/versions/{version} and returns one `PluginVersion`. Argument order differs among them: `create` and `list` take `plugin_id` first, whereas `retrieve(version, *, plugin_id, **params)` takes `version` first and requires `plugin_id` as a keyword.